Someone who wants live Indian Railways information in Claude, such as how a train is running, what a station board shows, which trains go between two stations, or the seats, fares, coach position and PNR status for a journey, can get it from a Claude marketplace plugin. That plugin also supports saved trips and alerts. It is called RailCore, and the developer that makes it is also named RailCore.